**I remember a Thomson Reuters executive speaking highly of one of the Claude models. Was it the CTO, talking about Claude Fable 5?**

Yes, you have both right. Joel Hron, CTO at Thomson Reuters, considers Claude Fable 5 a critical evolution in what is possible with AI for knowledge work. That assessment is Hron's own view of that specific model, as reported by Anthropic. Hron has spent years putting AI inside products trusted by lawyers and accountants. His reasons for the view are the subject of the piece "Working at the frontier: How Thomson Reuters builds AI for high-stakes professional work," which Anthropic lists among its resources on law.